Claude Duet purchases, paid through Link (Stripe's digital wallet) or Shop Pay (Shopify's wallet) during the research preview, have four support routes depending on the problem:

- Order status, delivery, returns, or a product refund: contact the store you bought from.
- A Link charge or Link account problem: select "Get help" in the Link app, or visit Link support.
- A Shop Pay charge or Shop Pay account problem: contact Shop support.
- Claude Duet chose a different product, store, or option than you intended: contact Claude support.